`web_fetch` fetches content from a URL, which makes it the tool for reading a page whose address the agent has. `web_search` searches the web for information, which makes it the tool for finding pages. In Claude Managed Agents both come with `agent_toolset_20260401`. The recommended practice is to start with both disabled and enable only the one, or ones, that the job needs.